"Learn to work agentically" is a section of AI Fluency for Scientists (beta), a Claude Academy course. It observes that in a chat you direct every step, so the AI saves you time only while you are there. It then shows how to hand over a whole workflow and how to know whether the result can be trusted. You finish with a tested skill that does part of your work the way you would, and an agent that reports on your field every week.